A crossword-construction tool has a model dropdown and a slider labelled "reasoning tokens." The developer, who calls the Claude API directly, needs to know which dropdown choices should leave the slider enabled.

The slider maps to extended thinking, the legacy option that sets `thinking` to `{"type": "enabled"}` with `budget_tokens`. On the Claude API it is offered through the Messages API for five models:

| Status | Models |
| --- | --- |
| Available | Claude Mythos Preview, Claude Opus 4.5, Claude Haiku 4.5 |
| Deprecated | Claude Opus 4.6, Claude Sonnet 4.6 |

The slider should be hidden for Claude 4.7 and later models, since they return a 400 error for such requests. Its range should start at 1,024 tokens and stay under `max_tokens`. For any model that accepts both modes, adaptive thinking with an effort level is the recommended choice.